A warehouse inventory agent looks up stock counts all day, and old lookups are cleared automatically as the conversation grows. Since moving to Claude Sonnet 5.6, the agent sometimes repeats lookups it made earlier, and once it reported a count that no tool returned.

The clearing comes from context editing, whose `clear_tool_uses_20250919` strategy removes old tool results. Claude 5.5 and earlier models get a warning before that happens. Claude Sonnet 5.6 gets none, so it might fetch the cleared results again.

The invented count is a separate risk, and it isn't new: Claude Sonnet 5.5 and Claude Sonnet 5.6 can both make up values that were cleared. The developer should test long sessions and confirm that the agent keeps the results it needs, such as the counts that go into its final report.